A freight company is moving its shipment-exception assistant from direct Claude API calls to Claude Managed Agents. The old code had a setting that told Claude how to reason before answering, and the engineer has spent an hour searching the agent definition for somewhere to paste it.

No such place exists. On `messages/create`, the `thinking` field sets whether Claude thinks in thinking blocks, for example:

```json
"thinking": {"type": "adaptive"}
```

An agent in Managed Agents has no `thinking` field, because Managed Agents sets the thinking configuration itself. The engineer should leave that object out of the agent and choose a model knowing what the platform applies. Managed Agents uses adaptive thinking, where Claude determines whether and how much to think. Claude 4.5 models are the exception: they get extended thinking, where Claude thinks against a token budget, and that budget is fixed.